A university's admin tool lists staff and their monthly Claude caps. Its developer replaced empty values with zero to tidy the table, and now people with no cap at all look as though they have the strictest one.

The university runs Claude Enterprise, and the tool calls `GET /v1/organizations/spend_limits/effective` in the Spend Limits API, which is limited to Claude Enterprise organizations. Each row there is a member's effective row: the spend limit that actually applies to them. Its `amount` field is nullable, and the two values he merged mean different things. An `amount` of `null` means unlimited, with no spend limit. An `amount` of `"0"` means the member cannot use Claude beyond the usage included in their plan.

He keeps the cases apart, labeling `null` rows "Unlimited" and `"0"` rows "Included usage only".